How large can a tool catalog get? A team building a workflow automation marketplace needs the answer. Partners have published 14,000 actions, and the plan is to send all of them with every Claude API request and let Claude look up whichever ones it needs.

The tool search tool suits this design, since it lets Claude discover and load tools on demand. Its ceiling is 10,000 deferred tools per request. A deferred tool is one marked `defer_loading: true`, whose definition is sent in the `tools` array but enters the context window only after a search finds it.

All 14,000 actions therefore can't be deferred in a single request. Because the limit applies to each request, the team can trim the array first, for example to the partner apps that a customer has connected, and stay at or under 10,000. At least one tool must remain non-deferred.